**Getting plain strings instead of JSON from the `ant` CLI**

*Question:* I'm new to shell scripting. I want the `ant` CLI to give me a plain string, not a JSON one, so I can drop it into a variable. Is there a switch for that, or do I have to clean it up myself?

*Answer:* There is a switch. Anthropic's `ant` CLI (anthropics/anthropic-cli) added the `--raw-output` option in version 1.3.0, released on 2026-04-23. It prints raw strings, meaning strings that are not in JSON form. The short spelling is `-r`, and both name the same option:

```
--raw-output
-r
```

Versions before 1.3.0 predate the option, so check your installed version if the flag is not recognized.